**Q: CoCounsel from Thomson Reuters runs on Claude, doesn't it? And who is it for?**

Yes. According to Anthropic's June 23, 2025 announcement of Citations, Thomson Reuters uses Claude to power CoCounsel, its AI platform. CoCounsel serves legal and tax professionals, helping them synthesize expert knowledge and deliver comprehensive advice to their clients. Anthropic featured Thomson Reuters as a customer spotlight for Citations, the API feature that lets Claude reference the exact sentences and passages of source documents. Jake Heller, Head of Product for CoCounsel, said there: "For CoCounsel to be trustworthy and immediately useful for practicing attorneys, it needs to cite its work."